After watching an AI tool produce a polished lesson plan in seconds, Noor, who is training to be a primary school teacher, wonders whether she has anything left to contribute.

Lesson 5 of Claude Academy's AI Fluency for Students course, "Being the human in the loop," addresses that worry. Its video concludes that your humanity, meaning your specific talents, experiences and perspectives, remains uniquely valuable and irreplaceable. The lesson's key takeaways say the same of human insight, judgment and care.

For Noor, those words point to concrete things: what she observed during her classroom placement, her sense of which activity suits a particular group of children, and her concern for a pupil who is struggling. The course places her in the role of decision-maker, the person who evaluates the AI's output and brings these qualities to the interaction.